# Field reference: frontmatter for Claude Code skills

A Claude Code skill stored as `skills/<name>/SKILL.md` begins with frontmatter, a YAML block of settings. The example-command skill, part of the example-plugin in Anthropic's `anthropics/claude-plugins-official` repository, lists five fields as supported in this layout: `name`, `description`, `argument-hint`, `allowed-tools` and `model`.

| Field | Purpose | Value in example-command |
|---|---|---|
| `name` | Identifies the skill and matches its directory name | `example-command` |
| `description` | Supplies the short text shown in /help | A one-line summary of the example |
| `argument-hint` | Shows the user hints for the command's arguments | `<required-arg> [optional-arg]` |
| `allowed-tools` | Pre-approves tools for this skill | `[Read, Glob, Grep, Bash]` |
| `model` | Overrides the model | Not set |

The first two fields label the skill. Because the identifier matches the directory, the skill named `example-command` lives in `skills/example-command/`, and a person browsing /help reads whatever `description` contains.

The last two fields affect how the skill runs. Tools named in `allowed-tools` are approved in advance for that skill, which reduces permission prompts. The example grants this to four tools: Read, Glob, Grep and Bash. For `model`, the example-command file offers "haiku", "sonnet" and "opus" as sample values for the override.